Comparing the named model lists for Enterprise Frontier Safeguards (EFS) for customer traffic leaves a small overlap. EFS is the beta Messages API feature that has the company or its customer hold the bucket for safety data. The Claude API and Claude Models on Google Cloud (Anthropic managed) name 16 models, while Amazon Bedrock (bedrock-runtime) and Claude Models on Google Cloud (Google managed) name three. Opus, Sonnet and Haiku are missing from the shorter lists, so the common ground is versions 5, 5.1 and 5.2 of Claude Fable.